A developer who wants a Claude-powered agent to respond as quickly as possible without dropping below a required accuracy needs a way to compare configurations on real tasks. Speed cannot be tuned alone, because quality, cost, and latency are balanced against one another in LLM workloads. Spending is handled by the Claude Cookbook's cost optimization cookbook. For speed, the matching guide is the notebook "Latency Optimization on the Claude API" (published November 2, 2026), which runs every Claude API latency lever through an eval to locate the fastest setup that still clears the bar.